The Zoho WorkDrive MCP connector, which lets AI assistants manage files and folders in WorkDrive using natural language, lists four tools on its Claude marketplace page:

- `ZohoMCP_executeTool`
- `ZohoMCP_getFeatures`
- `ZohoMCP_getSchema`
- `ZohoMCP_listTools`

Each tool name starts with the prefix `ZohoMCP_`, followed by `executeTool`, `getFeatures`, `getSchema` or `listTools`. These four names are the full tool list shown for the connector.